A medical terminologist receives extracted records with identifiers attached to each condition. They have the right format, yet one lookup returns nothing and another returns an unrelated concept.

Anthropic's clinical-note-extract skill, in the anthropics/healthcare repository, names this problem fabricated terminology codes, failure mode 3 in its `failure-modes.md` catalog. The catalog describes a model emitting SNOMED, CUI, MeSH, MedDRA or ICD identifiers that are syntactically well-formed but do not exist, or that exist but map to the wrong concept.

Two guards work together. Rule 4 tells the workers, the subagents that read the notes, never to emit a code; they return only what they read, such as the value and its verbatim span. The orchestrator's validation pass then runs in the calling session, with a span check and a per-system code lookup.